Every Saturday, a machine learning scientist logs in to check on experiments, and she would like to know whether anyone has handed that chore off. Anthropic's case study of Jane Street, a global trading firm where Claude is deployed nearly wall-to-wall, reports such an arrangement. Jane Street's researchers now supervise teams of AI agents, and those agents analyze code, monitor training runs and process results. Experiments that once needed constant supervision now run on their own over a weekend, according to the case study. People remain in the picture as supervisors of the agent teams. The case study describes the payoff of this way of working as higher research throughput.